**One refusal for unlisted agents and nonexistent IDs**

An agent left off the allowlist and an ID that doesn't exist at all produce identical wording from the TypeScript MCP server quickstart for Claude Managed Agents in anthropics/claude-quickstarts. The text alone therefore doesn't tell the two cases apart. When debugging, check whether the requested agent, or the agent behind the requested session, appears in `ALLOWED_AGENT_IDS`, the comma-separated allowlist of agent IDs. The answer that the tool returns in either case is "not available through this server".